The Tavily plugin for Claude Code structures its results as JSON. Tavily's listing in the Claude marketplace gives the reason for that format as easy downstream processing, meaning the later steps that consume the results. The plugin itself is a suite of search, extraction, crawling and research skills, powered by the Tavily CLI, that brings real-time web data into Claude Code.